Where do HTTP header instructions go when a remote Model Context Protocol (MCP) server is described for the MCP Registry (currently in preview)? They go in the same object that holds the endpoint's transport and address. In `server.json`, that object is one entry of the `remotes` array, with its `type` and `url` fields. The top level of the file is the wrong place. The property added as a sibling of those two fields is `headers`.

```json
"remotes": [
  {
    "type": "streamable-http",
    "url": "https://analytics.example.com/mcp",
    "headers": [
      { "name": "X-API-Key", "description": "API key for authentication", "isRequired": true, "isSecret": true }
    ]
  }
]
```